Setup that is still unfinished, a bucket in use, a failed check, and a delete in progress each have their own label in the Claude Console when an organization brings an Amazon S3 or Google Cloud Storage bucket to the Enterprise Frontier Safeguards beta. The full set is **Needs setup**, **Ready**, **Active**, **Failed last check**, **Draining**, and **Deleting**. With **Organization** selected at the top of the Data retention page (https://platform.claude.com/data-controls/retention), these labels appear for each bucket under **Storage destinations**.